**Before I touch any Anthropic SDK code, how can I see what token SPIRE will actually hand my workload?**

Request a JWT-SVID (the signed JWT carrying the workload's SPIFFE identity) from SPIRE Agent yourself and decode its payload. Then compare the claims with your Workload Identity Federation rule for the Claude API:

```bash
spire-agent api fetch jwt \
  -audience https://api.anthropic.com \
  -socketPath /run/spire/sockets/agent.sock \
  -output json \
 | jq -r '.[0].svids[0].svid' \
 | jq -rR 'split(".")[1] | gsub("-";"+") | gsub("_";"/") | @base64d | fromjson'
```

The first `jq` isolates the token and the second prints its claims. Run it from a process that matches the registration entry's selectors. If your SPIFFE implementation is something other than SPIRE, get the JWT-SVID from that product's CLI or Workload API client and decode the payload in the same manner.